**Q: Some of our researchers had Claude Science work saved on their laptops under other logins. There's an org setting for bringing that into their org account. What's it called in the activity log?**

Search for `claude_science_local_work_import_enabled`. That `type` appears in the `updates` array of a `ClaudeOrganizationSettingsUpdated` activity from the Claude API's `GET /v1/compliance/activities`. It records a change to the Claude Science setting that lets members access projects, sessions, and artifacts previously saved on their computer under other sign-ins, and add them to their account in the organization.

```json
{
  "type": "claude_science_local_work_import_enabled",
  "previous_value": false,
  "current_value": true
}
```

`previous_value` is the state before the change and `current_value` the state after. Each is an optional boolean or null.